On a freshly set up Linux machine, Helen granted write access to `/tmp/build` in her Claude Code settings, yet the build that Claude launched still couldn't write its output. The folder had never been created.

That explains the failure. `sandbox.filesystem.allowWrite` adds locations where Claude Code's sandboxed commands may write, but on Linux and WSL2 an entry pointing at a path that doesn't exist yet has no effect. Helen creates `/tmp/build` first, and then the entry applies:

```json
{
  "sandbox": {
    "filesystem": {
      "allowWrite": ["/tmp/build"]
    }
  }
}
```

A separate case is a file at one of the sandbox's protected paths. If Helen needs such a file changed, she edits it herself.